# Code review: a `blockedMarketplaces` list for Claude Code

An administrator wants to stop Claude Code users from taking plugins from three marketplace repositories owned by the GitHub account `untrusted`. A marketplace is a source that plugins are installed from. The draft was submitted as the project file `.claude/settings.json`:

```json
{
  "blockedMarketplaces": [
    { "source": "github", "repo": "untrusted/plugins" },
    { "source": "github", "repo": "untrusted/tools" },
    { "source": "github", "repo": "untrusted/extras" }
  ]
}
```

**File location.** `blockedMarketplaces` has managed scope only, so it belongs in the managed settings that the organization deploys. The entries themselves are well formed: the key takes an array of marketplace source objects in the same forms as `strictKnownMarketplaces`. Unset, it blocks no marketplace.

**Coverage.** Three named repositories miss any other one under that owner. The owner-wildcard form `"owner/*"` in a `github` entry blocks every marketplace repository under one GitHub owner, and it requires Claude Code v2.1.223 or later.

**A second request.** The administrator also asked to block `@skills-dir` plugins, which load from `~/.claude/skills/` or a project's `.claude/skills/` directory. That takes a `skills-dir` entry. The revised `managed-settings.json`:

```json
{
  "blockedMarketplaces": [
    { "source": "github", "repo": "untrusted/*" },
    { "source": "skills-dir" }
  ]
}
```

**Enforcement points.** Claude Code checks the blocklist when a marketplace is added and on plugin install, update, refresh and auto-update.

**Reach beyond the terminal.** If the administrator sets this key in the claude.ai admin console, claude.ai also applies it when anyone in the organization adds a marketplace from a git repository on claude.ai.